**Pricing from recorded actuals or first principles when Fusion is absent**

A quote line can get its hours with no geometry estimate at all. In that case they start from recorded actuals if the plant has them, and from first principles if it does not, with a label saying which basis applied. This route is open when Fusion is not connected, as an alternative to reviewing a hand-entered feature list. The Claude for Manufacturing plugin's `rfq-to-quote` skill describes it as skipping step 7, the design step, and the estimator's stop at Gate 3 applies to it all the same.